**Getting a worker back without waiting an hour**

After a classroom workshop, an instructor's machine is full of sessions that students created for a quiz-writing agent and never messaged. All 10 workers in the self-hosted Claude Managed Agents Docker Compose stack are taken, so his own session's tool call waits. Such unmessaged sessions can hold their workers for up to an hour, and he would rather not sit that out.

Archiving releases them. In the `docker compose` terminal, he lists the sessions that hold containers:

```bash
docker ps --filter label=cma-server.sandbox --format '{{.Label "cma-server.session"}}'
```

In the `ant` terminal, he presses Ctrl+C to leave the chat, archives each listed session that he doesn't use, and reconnects:

```bash
ant beta:sessions archive --session-id <session-id>
ant beta:sessions connect "$SESSION_ID"
```

The pending tool call finishes once a worker takes his session.